Does building an agent with Claude always mean writing the agent loop yourself? It does not. Two of the three build paths spare the developer that job: Claude Managed Agents hosts the loop on Anthropic's side, and the Claude Agent SDK provides one that runs in the developer's own process. The remaining path, where authoring the loop falls to the developer together with running tools and infrastructure, is the Messages API.